**Q: I've been asked to write the "report and investigate" part of our runbook for a compromised MCP tunnel in Claude Enterprise. What belongs in it?**

It needs three steps, in this order:

1. **Notify Anthropic.** Contact your Anthropic account team, and report any revoke that failed.
2. **Rotate OAuth tokens and secrets.** For each server that the tunnel routes to, rotate the OAuth tokens and secrets that the server issued. An authorization server behind the tunnel is included.
3. **Review the logs.** Look for unrecognized activity in the tunnel logs that you saved earlier in the response, such as `~/tunnel-logs.txt`, and in your MCP servers' logs.

These steps come after the tunnel is archived and the stack is stopped.